**A `SKILL.md` at the root of a Claude Code plugin**

A plugin author who hits the validation error for a root-level `SKILL.md` sees a suggestion to use the plugin root. That advice was added on August 4, 2026, in Claude Code 2.1.221. The same release changed which values plugins accept for the `skills` path, adding `"."`.